`user_profile_billing_not_authorized` and `401 authentication_error` can both follow an ended connection in Linked billing (Claude Platform OAuth, beta). When removing a test user ends a connection that they approved, new requests that bill the organization are refused with the first error. A request that carries the ended connection's access token can get the second one instead.